**We set up the regulatory-legal plugin from claude-for-legal in a hurry and never defined what "material" means for our team. My guess is the feed check still runs on some defaults. Is that right?**

Yes. When the materiality threshold, the setting that sorts regulatory items by importance, is empty, Anthropic's reg-feed-watcher skill has Claude fall back to the default materiality tiers and carry on. Claude is also told to disclose this by appending a note that begins: "This output used the default materiality tiers because your configuration doesn't have custom thresholds set." The note goes on to give two ways of tuning the thresholds: run `/regulatory-legal:cold-start-interview --redo`, or edit `~/.claude/plugins/config/claude-for-legal/regulatory-legal/CLAUDE.md`. An empty watchlist is handled differently, since that stops the run.